A change to `thinking.type` in an ongoing Claude Messages API conversation belongs between turns, never during a tool loop. The field controls whether thinking is turned off on models that allow it, with `"disabled"` on Claude Haiku 5.5 or `"between_tools"` on Claude Sonnet 5.5. Even a well-timed change has two costs. Cached messages miss the cache, and any thinking blocks kept from earlier turns continue to be billed as input.